The `ncr-writeup` skill in Anthropic's Claude for Manufacturing plugin fixes the order in which a nonconformance report (NCR) recommends containment of suspect parts. The customer side always comes first:

```
installed_at_customer
at_customer
in_transit
wip_at_machine
finished_goods
```

The skill's reasoning is that parts already in a customer's product are the escape, with a contractual clock running, whereas parts on the plant's own shelf can wait an hour.